**When to use reference mapping**

Reference mapping, or label transfer, predicts cell types in unannotated query data using a model pre-trained on an annotated reference. The label transfer reference of the scvi-tools skill, in Anthropic's bio-research plugin, recommends it on four grounds. It serves to annotate a new dataset with an existing atlas. It gives consistent annotation across multiple studies. It offers speed, because there is no need to re-cluster and manually annotate. It offers quality, because it draws on expert-curated reference annotations.